**My skill version upload to the Claude API came back as a 400. The status alone tells me nothing. What should my error handler look at?**

Read `error.details.error_code` in the response body. For Create Skill Version, `POST /v1/skills/{skill_id}/versions`, five specific codes arrive with HTTP status 400:

- `claude_code_key_creator_not_member`
- `cmek_key_disabled`
- `cmek_key_network_blocked`
- `organization_on_hold`
- `storage_quota_exceeded`

A sixth code, `cmek_context_unavailable`, comes with HTTP status 503, so a handler that inspects the body only on 400 responses would miss it. The endpoint can also return the Claude API's general HTTP errors, so include a fallback branch for failures that match none of these six codes.